**Reading the feedback service's response code in Claude Code**

Sometimes the feedback service answers a Claude Code report with a response code instead of confirming it. Claude Code puts that code in parentheses, and adds the service's explanation after a colon whenever one was sent. A 403 with an explanation, for example, appears as `(server returned 403: Access Forbidden)`. The general shape is `(server returned <status>)`, shown immediately after the words `Couldn't send feedback`.